**Will failing closed knock out our own mods too?**

*I run Claude Code for a mid-size team and we ship several internal mods. If my policy check throws and the catch handler starts refusing things, do those go down as well?*

They won't if the `.catch` handler on your `plugin.register` hook opens with this line:

```javascript
if (e.tier !== 'user') return next(e)
```

`e.tier` says where the loading mod would run, and is one of `prepend`, `user`, `append`, or `builtin`. Every mod a person installs is `user`. The line hands everything outside that tier to `next(e)`, so a failed check leaves built-in mods and the mods your organization lists free to load. Only `user`-tier mods reach the blocking lines after it. The handler is for a check that throws, and it isn't dependable for a check that overruns its time limit.